**No verdict on your bucket yet**

Activating a customer-owned Google Cloud Storage bucket, or attaching it to a workspace, can end without Anthropic having run its check at all. In Enterprise Frontier Safeguards (beta), the response to that situation is to resend the Admin API request in a few minutes and to contact your Anthropic account team if it continues to fail the same way. The sign to look for is HTTP status 503 with `error.details.error_code` missing from the error.